**Q: What happens between "raw hits from every tool" and "final answer" in the enterprise-search plugin?**

Anthropic's knowledge-work-plugins repository defines this in the plugin's knowledge-synthesis skill as a six-step synthesis workflow. The input is raw results from all sources, and the output is a coherent answer with sources. In order, the steps are:

1. Deduplicate
2. Cluster
3. Rank
4. Assess confidence
5. Synthesize
6. Format

The first three steps organize the material: repeated information is merged, related results are grouped by theme or topic, and everything is ordered by relevance to the query. Step 4 judges how far the results can be trusted, step 5 writes a narrative answer with attribution, and step 6 picks the level of detail that suits the number of results.